**We already ship an iOS and Android app in React Native, and I'd like to design our own video screens from the ground up. I'm assuming the React Native Meeting Embed flow in the Zoom plugin for Claude is the right starting point. Is it?**

Probably not, because of the custom video part. The "React Native Meeting Embed" guide in the partner-built Zoom plugin lists three conditions for using the flow. Your iOS/Android app already uses React Native, which you meet. You need to join or start Zoom meetings inside the app's navigation. And you want the Zoom Meeting SDK's own UI, delivered through the React Native wrapper, "not a custom video stack". Building your own video screens runs against that third condition.